While opening a new client file, an attorney named Saoirse is asked what kind of work it is and how sensitive it is. She would like to know the available choices before she answers.

Both lists come from the intake interview of the matter-workspace skill in the privacy-legal plugin of Anthropic's claude-for-legal repository, which runs on `/privacy-legal:matter-workspace new <slug>`. A matter is one client or engagement.

The matter types listed for privacy-legal are PIA (processing activity), DPA review, DSAR, regulator inquiry, transfer-mechanism review, incident and other. The skill has Claude read the plugin's practice profile for typical categories.

Three confidentiality levels are offered: standard, heightened and clean-team. Choosing heightened prompts extra care in cross-matter settings. If Saoirse's engagement fits none of the named types, "other" is the category that remains.